**I'm new to Merkle proofs and would rather not write the checking code myself. Does Anthropic ship a tool for verifying the Access Transparency log?**

Yes, it is called `axt-verify`. It is Anthropic's open-source verifier for the Access Transparency transparency log, and it is hosted at https://github.com/anthropics/axt-verify. The log, which is in beta and available through the Compliance API, lets you check that no event was removed or altered after being committed.

The tool needs `ANTHROPIC_COMPLIANCE_ACCESS_KEY` to be set. Passing `--save FILE` writes out the checkpoint (the log's signed commitment to its entries) that a run verified, and `--from FILE` on a later run makes the log prove it still extends that checkpoint. Running `axt-verify events FILE` checks events you exported from the Activity Feed.